Dana sells security software to forty accounts and cannot reread all of them every Monday. She wants to know what moved since she last looked and what deserves her morning.

The watchlist skill handles this. It belongs to the partner-built Common Room plugin in the anthropics/knowledge-work-plugins repository, a plugin that connects Claude to Common Room's MCP server. The skill monitors a seller's accounts and champions for what changed since the last check: intent and web visits, score jumps, new people engaging, hiring and news, opportunity changes, buyers who left, and champions who joined a new company.

It then ranks what needs action, leading with the three to five changes most worth acting on, and hands off the follow-up. For an engagement spike, for example, the next step is the plugin's account-research or compose-outreach skill.